An IT administrator at a retail group only wants to see what the logistics subsidiary has built in Claude. Today he downloads the whole group's list and deletes most of the rows by hand.

The Claude Compliance API can narrow `GET /v1/compliance/apps/code/artifacts` on the server. The `organization_ids[]` parameter takes up to 500 IDs, each either an `org_...` ID or an organization UUID, which he can enumerate with `GET /v1/compliance/organizations`. The `user_ids[]` parameter filters by the Artifact's owner and takes up to 200 user IDs, which come from `GET /v1/compliance/organizations/{org_uuid}/users`.

```bash
curl -G https://api.anthropic.com/v1/compliance/apps/code/artifacts \
    --data-urlencode "organization_ids[]=a1b2c3d4-e5f6-4789-a012-3456789abcde" \
    -H 'anthropic-version: 2026-10-21' \
    -H "Authorization: Bearer $ANTHROPIC_COMPLIANCE_API_KEY"
```

If he later wants one planner's work, he sends `user_ids[]=user_01WxYzAbCdEfGhJkMnPqRsTu` in the same way.